**We have dozens of Slack channels. Can I stop members from editing Claude Tag's channel instructions everywhere at once, and does that shut out our channel managers too?**

You can do it from one place. Set **Channel member edits** to **Block** on a workspace's page to lock channel instructions across every channel in that workspace, or on the **Slack** page to lock them across every channel beneath it. The setting is under **Channels** on the page's **Advanced** tab in the Claude Tag admin settings. Channel managers are the exception. With **Block** set, a channel manager can still edit instructions, change the default model, and change **How Claude participates** from the **Configure** page in a channel assigned to them.